`tool_use_id` and `custom_tool_use_id` are the two field names through which Claude Managed Agents reply events refer to a custom tool call. `user.tool_confirmation`, which carries an allow or deny decision, uses `tool_use_id`. `user.custom_tool_result`, which carries the tool's output, uses `custom_tool_use_id`. Both hold the `id` of the same `agent.custom_tool_use` event, as these TypeScript objects for the beta `client.beta.sessions.events.send` show:

```typescript
{ type: "user.tool_confirmation", tool_use_id: event.id, result: "allow" }

{ type: "user.custom_tool_result", custom_tool_use_id: event.id,
  content: [{ type: "text", text: "All 42 tests passed." }] }
```